During a lunch-and-learn at a company that makes garden-design software, someone asks the engineer demoing a repository-editing agent whether zero data retention applies to it. The engineer guesses yes and promises to confirm.

The guess was wrong. GitHub access in Claude Managed Agents, a beta feature using the `managed-agents-2026-04-01` header, is not eligible for zero data retention (ZDR). One exception exists: self-hosted Managed Agents under Legacy ZDR. Sessions are stateful resources, and their transcripts persist until the developer deletes them. GitHub access is not eligible for HIPAA either, and that ineligibility applies to all Managed Agents sub-features, not only to GitHub. The accurate follow-up to the colleague is that the demo qualifies for neither program, unless it runs as self-hosted Managed Agents under Legacy ZDR, in which case only the ZDR answer changes.